# Troubleshooting organization analytics reports in the Claude API

These entries cover rejected requests and gaps in results from the organization analytics endpoints. Get Connector Usage (`GET /v1/organizations/analytics/connectors`), which the last two concern, serves Claude Enterprise organizations and requires the `read:analytics` scope.

**A request to `/apps/chat/projects` is rejected after adding a product breakdown.**
That endpoint has no product dimension. Both `group_by[]=product` and a filter such as `filter[]=product:chat` are refused there. Remove the `product` entry.

**A per-product report from `/plugins` shows no `chat` or `office_agent` rows.**
Nothing is missing. Plugin attribution exists only for `cowork`, `claude_code` and `chat_cowork_unified`, so no other `product` value occurs on `/plugins`. The value `chat_cowork_unified` means Chat and Cowork unified, which brings Cowork's features inside claude.ai chat.

**A connector row has an `rbac_group_id` but a null `rbac_group_name`.**
The role-based access control group has been deleted, or its display name could not be resolved. The name accompanies the id only when name resolution is available. Identify the group by `rbac_group_id`, which stays the stable key.

**The unified chat count on a connector row is null or slightly off.**
`chat_cowork_unified_metrics.chat.distinct_conversation_connector_used_count` counts distinct conversations that used the connector, just as `chat_metrics.distinct_conversation_connector_used_count` does, but for activity recorded while members had Chat and Cowork unified switched on. Null marks an aggregated row for which a distinct count cannot be computed, so do not read it as zero. A small discrepancy is expected in date-range mode (`starting_date` and `ending_date`), where the figure is approximate with a typical error below 2%. If the whole `chat_cowork_unified_metrics` object is absent, Chat and Cowork unified is not available there.